"We need more weekday bookings," the owner of a climbing gym tells Marcus, the staff member who runs the gym's Facebook Page. Marcus understands the aim but cannot yet say what a single post should do about it or how he would tell whether it worked. The `facebook-post-editorial-brief` skill addresses this gap between an aim and a post. It ships in Facebook Posts Skills - Automations.app, a Claude marketplace plugin of 12 Agent Skills. Per its listing, the skill turns a business goal into a focused organic Facebook Page post brief with one reader outcome and measurable evidence. Marcus would start from the weekday-bookings goal, and the resulting brief would settle on a single outcome for the reader along with evidence that can be measured. Its scope is organic Page posts only; it excludes Ads, Reels and publishing.